**Q: Our webinar wrapped up yesterday, and my manager wants to know who came, who didn't, and what people asked. Can I pull that from Zoom?**

Yes. The Zoom Meetings API has five GET endpoints under `/past_webinars/{webinarId}`, as listed in the Zoom plugin's reference in Anthropic's knowledge-work-plugins repository:

- `/participants` lists webinar participants (`listWebinarParticipants`).
- `/absentees` gets the absentees (`webinarAbsentees`).
- `/qa` lists the Q&As of the past webinar (`listPastWebinarQA`).
- `/polls` lists past poll results (`listPastWebinarPollResults`).
- `/instances` lists past webinar instances (`pastWebinars`).

The names in parentheses are operation IDs. For your manager's three questions, call `/participants`, `/absentees` and `/qa`. The full path for absentees, for example, is `GET /past_webinars/{webinarId}/absentees` on the base URL `https://api.zoom.us/v2`.